The founder of a small biotech company wants to know, before her Phase 2 trial starts, exactly which result will tell her that the study succeeded.

That result is the primary endpoint. An endpoint is a specific measurement or observation used to assess the effect of the study intervention. According to the NIH/FDA clinical protocol template in the clinical-trial-protocol skill of Anthropic's anthropics/healthcare repository, the primary endpoint is the basis for concluding that the study met its objective, which the template illustrates with the phrase "the study wins".

For that reason, the template asks that the primary endpoint be clearly specified and that its importance and role in the analysis and interpretation of study results be defined. It also notes that Phase 2 and 3 trials often include primary objectives, and therefore primary endpoints, to demonstrate effectiveness. Her team writes that definition into the Primary row of the table in Section 3.